Pre-warming the prompt cache is one of three Claude API techniques for the first request after a quiet spell; the other two are a longer cache duration (TTL) and keep-alives. All three address the same gap, and all three are billed. Any proposal to use one should list its cost beside the seconds it saves. Pre-warming has a further condition: it makes sense only when a user actually sees the wait on that first request.